# Choosing a TestDino Manual-Run Tool

The testdino-manual-runs skill belongs to the TestDino plugin in the anthropics/claude-plugins-community GitHub repository. Its territory is manual execution runs in TestDino and the case-level results they contain: it lists runs, creates runs for a release, inspects a run, assigns cases and marks results. Which tool fits a request depends on whether the request reads or changes data, and on whether it concerns a whole run or one case.

**Is the user looking for a run?** Use `list_manual_runs`. It discovers runs by name, state, release, environment or tags, which suits a request like "list manual runs for a release".

**Does the user want details about one run?** Use `get_manual_run`, which inspects a single run's metadata along with its rollup stats.

**Is the change about the run as a whole?** Run-level metadata changes go to `create_manual_run` or `update_manual_run`. A request such as "create a manual run for sprint MS-12" falls in this category.

**Does the user want to see the cases in a run?** `list_run_test_cases` is the tool for a request like "show all test cases in run RUN-12".

**Is the change about one case?** Two calls are involved, in a set order. The skill tells Claude to run `list_run_test_cases` before any individual case is altered, and only then to call `update_run_test_case`. That second tool handles three kinds of edit: assigning the case, changing its result and updating its elapsed time.